A real-estate listings company is adding a panel to its internal dashboard. The panel's data says `available` for an Amazon S3 bucket, while a colleague looking at the Claude Console sees **Ready**, and they suspect a mismatch.

Both describe the same state. For customer-owned storage with Enterprise Frontier Safeguards (EFS, in beta), the Admin API reports a bucket's lifecycle stage in `status.type`, and each value corresponds to a Console label:

| `status.type` | Console | Meaning |
| --- | --- | --- |
| `pending_configuration` | Needs setup | Registered but not activated yet |
| `available` | Ready | Activated, with no workspace using it |
| `active` | Active | One or more workspaces are set to use it |
| `draining` | Draining | Unused now, but used earlier by at least one workspace |

The dashboard can translate the four values with this mapping so that both teams read the same words. Two of them, `pending_configuration` and `available`, have names that differ from their labels.